The blurb for a gardening manual showed up on the page of a crime novel. A secondhand bookshop's developer traced the mix-up to a Go import script that paired the first bulk result with the first book, the second with the second, and so on down the list.

Results from Claude Platform's Message Batches API, which handles Messages API requests asynchronously, arrive in any order. Position says nothing about which request a result answers. Each request carries a custom ID chosen by the developer, called `CustomID` in the Go SDK, and each result carries that ID too. The fix is to set `CustomID` from the book's identifier when creating the batch and to look it up when reading:

```go
for stream.Next() {
    result := stream.Current()
    book := booksByID[result.CustomID]
    fmt.Println(book)
}
```

Here `stream` comes from `client.Messages.Batches.ResultsStreaming`, and `booksByID` is the shop's own map.